An office manager at a small architecture firm keeps the list of tools that staff may add to Claude. A designer has asked for one that turns text cards into short videos, and the manager wants to know whether anyone has confirmed who built it.

The plugin in question, Video Generator by MegaScenes, shows a developer tier of Verified on its Claude marketplace listing. The listing explains the label in one sentence: "Verified plugins come from developers whose identity Anthropic has verified." The manager can therefore record that the maker is MegaScenes and that Anthropic has verified this developer's identity. That definition concerns who the developer is. To check it herself, she opens the Video Generator listing and reads the "Developer tier" line, which appears beside "Made by MegaScenes" and offers a "Learn more" pointer.